**Choosing a leak response for a research preview MCP tunnel in Claude Enterprise**

An MCP tunnel carries requests to your MCP servers, and a research preview tunnel in claude.ai has more than one leak procedure. Pick the procedure from the banner or the token shown on the tunnel's page. The **Beta** badge doesn't decide it.

When the page says "Use connect tokens for this tunnel", or displays a **Beta token**, there are three cases. They aren't alternatives, so work through every case that fits your incident.

| What could be exposed | What to do |
|---|---|
| The Beta token | An Owner rotates it, because this token offers no **Revoke**. The Owner contacts your Anthropic account team as well. |
| A Tunnels API key, a cluster, a host, or an Owner's account | An Owner starts by revoking each active Tunnels API key: **Tunnels** page, **Tunnels API**, **Manage keys**. Further steps follow, depending on which item was exposed. |
| Anything else | Use the response for a compromised MCP tunnel if one of its compromise cases applies. If none does, use the standard response to a leaked token. |

An incident can land in two rows. If someone finds both the Beta token and a Tunnels API key where others can read them, the Owner rotates the token, contacts the account team, and revokes the active keys too.

One limit covers all three cases. If the response requires checking a tunnel whose release is older than 3.0.0, request that check from your Anthropic account team. Leave every certificate unrevoked until then.